`Attachment.ref` accepts three forms in hillclimb state schema v2 (claude-api skill eval reports): a path relative to the flow root, a `data:` URI, or a URL. Size matters for the path form. When the report is built, a path under 2 MB is inlined as a `data:` URI, and a larger one is shown as a download chip.

```json
[
  { "ref": "inputs/chart.png" },
  { "ref": "data:text/plain,hello" },
  { "ref": "https://example.com/spec" }
]
```